In a screenwriting assistant, a writer and Claude have been polishing one line of dialogue over the last few exchanges. The session is long and needs shortening, but a paraphrase of those final exchanges would lose the exact wording being revised.

Compaction on demand, in beta on the Claude API, handles this with an option called compaction that keeps recent turns. Compaction replaces turns with a summary that Claude writes on the server, and with this option the summary covers only the older turns. The last few reach Claude word for word. The app uses the `compact-2026-09-04` beta header and the top-level `compaction` parameter, then places the returned block first in `messages`, replacing only the messages it summarizes.

Compaction at a token threshold, the other beta kind, can also preserve recent turns verbatim. It does so only when the app pauses after compaction and reinserts those turns.